The app UI layer and the meeting orchestration layer are the first two of four layers listed in the Zoom plugin's architecture for Zoom Meeting SDK Android apps. The UI layer is a wrapper built as an Activity, a Fragment or Compose. The orchestration layer is a state machine whose scope is init, auth, join and start. The Zoom plugin is a partner-built Claude plugin in Anthropic's knowledge-work-plugins repository.